**Keep build-phase hooks fast**

A Claude Code hook runs on each action that matches it. Most of Claude's actions are file edits and shell commands during implementation, so the build phase is where hooks can end up firing most often. Build-phase hooks should therefore be fast and scoped to the file that changed. Heavier checks, such as the full test suite, belong at the commit or the pull request.